An advance notice of proposed rulemaking (ANPR) or a request for information (RFI) imposes no requirements on a company, which leaves nothing to compare line by line with its policies. The output called for in that case is a single paragraph on future exposure and the policies that exposure would reach, termed a pre-positioning analysis. A full gap-closure diff and rows of "no gap" findings are both ruled out. Claude receives this instruction from the `policy-diff` skill of the regulatory-legal plugin, in Anthropic's claude-for-legal repository.